**Moving from the workshop's fake tools to production**

The agent code doesn't change when a tool from Anthropic's Agent SDK workshop is connected to a live service; only the mock implementation gets replaced with a real API call. The workshop fakes its data so that sessions aren't spent getting Salesforce or Jira credentials working, and so that third-party outages, rate limits or API changes can't derail it. The swap is possible because the Claude Agent SDK for Python keeps one contract for both cases, the `@tool` contract.